Before his team adds anything to its AI tooling, an engineering manager at a cooking-video site asks one question: do we know who made this? His developers want a plugin that helps with their video player, and he opens its marketplace page to check.

On the Bitmovin plugin's page in the Claude plugin marketplace, the developer tier reads Verified. The marketplace defines the label this way: "Verified plugins come from developers whose identity Anthropic has verified." For the manager, that answers the question he asked, since the tier is a statement about the identity of the developer behind the Bitmovin plugin. The page where the tier appears is https://claude.com/marketplace/plugins/bitmovin, which also describes the plugin as teaching Claude to integrate the Bitmovin Web Player SDK.